An embedded systems engineer is starting a blank C++ file for a Linux program that will pass custom messages between Zoom session participants. She isn't sure what belongs at the top of the file, or where to find Zoom's own reference project.

The command channel example in the Zoom plugin, from Anthropic's knowledge-work-plugins repository, shows the setup for the Zoom Video SDK. Its `CommandHandler.h` includes `zoom_video_sdk_api.h`, `zoom_video_sdk_interface.h` and `glib.h`, along with the standard `string` and `functional` headers, and then uses the `USING_ZOOM_VIDEO_SDK_NAMESPACE` macro. GLib matters because SDK calls must run on the GLib main thread, with `g_idle_add()` used to schedule them from background threads.

```cpp
#include "zoom_video_sdk_api.h"
#include "zoom_video_sdk_interface.h"
#include <glib.h>
#include <string>
#include <functional>

USING_ZOOM_VIDEO_SDK_NAMESPACE
```

The example names Zoom's videosdk-linux-raw-recording-sample repository as the official sample, at https://github.com/zoom/videosdk-linux-raw-recording-sample.